**Q: Two tickets in my queue for our Claude Enterprise MCP tunnel: replace the CA, and change the certificate option. A replacement is already underway. Does order matter, or can a teammate take the second ticket in parallel?**

Order matters. Finish any certificate authority (CA) replacement on the tunnel before anyone starts the certificate option change, so your teammate's ticket waits until yours is closed.

After the replacement is complete, the option change can begin. It consists of adding a second install that uses the new certificate option and removing the install that was running. While both installs are connected, each counts toward the tunnel limits and either one can receive any request.